Every Monday a Cowork task in the cloud compiles a supplier report for Gabriel's purchasing team. He wants the tool arguments from those runs in his collector, and his laptop's device policy lists `toolDetails`, but the events show only metadata.

In Cowork monitoring (OpenTelemetry export on Team and Enterprise plans), a run of a cloud scheduled task that starts its own session follows the organization's **Content capture** checkboxes and ignores the `otlpContentCapture` device key. With no saved selection, that run carries metadata only, which is what Gabriel sees.

An admin with a role such as Owner can select **Tool inputs** under **Monitoring** in **Organization settings > Data and privacy** and save, provided the organization has the checkboxes. A run that continues an existing session behaves differently: it carries whatever that session carries.